**New to this. If I resume yesterday's Claude Code session, does my status line script run right away, or does it wait until I send a message?**

It runs at the start. Claude Code executes your status line script, the command whose output fills the bar at the bottom of the interface, once when a session starts, and resuming a session counts as a start. You don't need to send anything to get that first run.

From then on, the script runs again when an update trigger occurs. A new assistant message arriving is one such trigger, and a change of permission mode is another. So the pattern is one run at session start or resume, followed by a re-run on update triggers.